A catering company's event planner was designed with a separate persistent notebook for each concern: allergens, suppliers, venues, staffing, pricing, equipment, transport, client tastes, seasonal menus and past feedback. That makes ten, and the plan is to give all of them to every run.

Ten is too many. Each notebook would be a Claude Managed Agents memory store (public beta), a workspace-scoped collection of small text documents listed in `resources[]` when a session is created, and one session can have at most 8 memory stores.

Since a store holds many memories, each a text file addressed by `path`, related topics can share one. Equipment and transport could become `/equipment.md` and `/transport.md` in a single logistics store, and suppliers and pricing could merge likewise, which brings the count to 8. Alternatively, each session can list only the stores that its event needs.